"Training/education simulation" is the third scenario in the Unreal Meeting SDK skill of the partner-built Zoom plugin in Anthropic's knowledge-work-plugins repository. Learners join via an Unreal experience. Session controls and overlays are simplified in Blueprint, the Unreal layer that the skill associates with low-code UI work. The scenario also includes a fallback path for wrapper/API differences across versions.